**Q: How can I tell which parts of a differentiated social studies plan came from the standards database and which didn't?**

Look at the footer on the teacher plan. When Anthropic's `k12-lesson-differentiation` skill retrieves a Social Studies standard from the Learning Commons Knowledge Graph (KG), it has Claude add this note:

*"Standard text retrieved from the Learning Commons KG. Prerequisite and forward standard grounding reflects [state] standards vertical alignment."*

The first sentence covers the wording of the standard, which came from the graph. The second covers the earlier and later standards, which did not: the graph's `find_standards_progression_from_standard` tool returns no data for social studies, so Claude draws them from knowledge of how the state's standards align across grades. The bracketed `[state]` is a placeholder for the state.